**`agent.spawn` and related additions in Claude Code 2.1.289**

`agent.spawn` was added for teammates in Claude Code 2.1.289, released October 3, 2026. It came with two companion additions concerning agents. Plugin hook events began using one agent id across events, and `$.agent.list()` gained idle and waiting states. All three were listed together as the single new-feature entry of that release.